A grading tool for math competitions stores a short account of Claude's reasoning next to each score. It runs Claude Sonnet 5.6 with `display: "summarized"` and a tight `max_tokens`. For the longest proofs the stored account is blank. The developer switched from streaming to plain requests, hoping to capture partial text, and got the same blank.

On Claude Sonnet 5.6 and Claude Opus 5.6, a `thinking` block's summary is delivered only after its reasoning finishes. When something interrupts the reasoning first, the block ends up with no summary. A refusal can do that, as can an error or a limit such as `max_tokens`. Streaming and non-streaming requests behave alike here, so changing modes doesn't help. The tool should handle the interruption itself by checking the stop reason and dealing with errors, and should accept an empty `thinking` field for those proofs.